The training coordinator at a clinic network wants Claude to build orientation decks about parking, shift schedules, and the staff directory. The network's Claude organization has a HIPAA-ready configuration, and she asks the Owner whether deck building can be enabled.

It can. In organizations with HIPAA-ready configurations, an Owner can turn on Claude Docs, Slides, Design, Data, and Motion (beta) in Organization settings > Artifacts after accepting the terms. Slides is the template that starts decks users can present and export to PowerPoint.

These features aren't covered under the organization's Business Associate Agreement (BAA), so protected health information (PHI) must be kept out of them. A deck about parking and schedules fits that rule, while one containing patient details does not.